`workflows.max_live_threads_per_run` and `workflows.max_live_threads` limit simultaneous dynamic workflow agents on a self-hosted Claude Managed Agents server. The first (`CMA_WORKFLOWS__MAX_LIVE_THREADS_PER_RUN`, default `64`) is the most agents one run can have at once, and the others wait. The second (`CMA_WORKFLOWS__MAX_LIVE_THREADS`, default `128`) is the most agents that all of one session's runs can have at once. Both share a range: a minimum of `1`, and a maximum of `2000` with `store.backend: postgres` or `128` with `memory`.